**How owners learn the balance is running low**

Owners and Primary Owners of a Claude for government organization are warned at two stages: first as the balance of the billing account that funds them gets low, then when it is exhausted and requests are refused. The warning arrives by email and also shows across all pages of the organization admin portal. Organizations whose seat tiers are all Anthropic-managed receive no such warning in either form. The notice in the portal is the spend-alert banner.